# Planning checklist: reading 200 pages through the Message Batches API

A developer plans to send 200 requests, each with one URL in the user message, and have Claude summarize the content with the web fetch tool. Four questions settle the plan.

**Can a batch use web fetch?** Yes. Requests in the Message Batches API can include the tool, and web fetch tool calls there have the same pricing as those in regular Messages API requests.

**How many tokens will the fetched content add?** Typical figures are about 2,500 tokens for a 10 kB average webpage, about 25,000 for a 100 kB large documentation page, and about 125,000 for a 500 kB research paper PDF, or roughly 250 tokens per kB. For a mix of 180 webpages, 15 documentation pages and 5 papers at those sizes:

- 180 × 2,500 = 450,000 tokens
- 15 × 25,000 = 375,000 tokens
- 5 × 125,000 = 625,000 tokens

The total is about 1,450,000 tokens, and the five papers are the largest share.

**Does the model choice matter for availability?** No. Web fetch is available on every Claude model.

**What data handling terms apply to the tool?** On `/v1/messages`, web fetch is eligible for zero data retention (ZDR), with restrictions for Covered Models. The publishers of the fetched sites might retain request data, including fetched URLs and request metadata, under their own policies. The tool version matters as well. From `web_fetch_20260209` onward, web fetch uses dynamic filtering (Claude runs code that filters content before it enters the context window), so those versions are not eligible for Legacy ZDR or EFS ZDR by default. Adding `"allowed_callers": ["direct"]` to the tool disables dynamic filtering.